**A repository preview vanished from a Claude project, but the conversations remain**

If a Claude project still has its conversation history while the preview of a GitHub repository has disappeared and the contents can't be opened, lost access to that repository explains it. This is how the GitHub integration handles the situation: viewing the repository's contents ends in projects where it was previously added, and the history of conversations is kept.